Back from a weekend, Elias finds that several of the MCP servers his Claude Code session relies on have failed or need him to authenticate. His habit has been to restart everything and hope.

The `/mcp` command in Claude Code manages MCP server connections and OAuth authentication. With no argument it opens an interactive list. Passing `reconnect`, `enable` or `disable` with a server name or `all` changes connection state without opening the list. For his Monday problem, one line fits, since it retries every server that failed or needs authentication:

```
/mcp reconnect all
```

To switch off a single server that he named `tracker`, he types `/mcp disable tracker`, and `/mcp enable tracker` turns it back on. In non-interactive mode (`-p`), `/mcp` with no argument prints a text summary of server status.